Restricting the hosts that Claude Code Desktop SSH sessions may reach is an organization's decision, made in its deployed managed settings with `sshHostAllowlist`. Adding connections is open to individual users as well. To list an SSH connection in the Desktop environment selector, use `sshConfigs`, and when a command supplies the host, use `sshHostCommands`. Those two keys are accepted in the user file `~/.claude/settings.json` and in managed settings, but not in a project or local settings file.